`client.beta.sessions.events.stream()` opens the server-sent events (SSE) stream of a Claude Managed Agents session, which delivers the events the agent emits as it works. A client should always call it before sending the kickoff event, meaning the first event that sets the agent going, such as a `user.message`. With the order reversed, the agent may process the kickoff and emit its first events while no consumer is attached, and the client misses them. The call shown is from the TypeScript SDK's beta namespace, and other languages follow the same shape.